Skills sometimes direct Claude to reference files kept in their plugin's install folder, which may sit outside the folders an administrator permits. In Claude Desktop Code sessions, Claude can still open and search those files with Read, Grep, and Glob for qualifying plugins, but it can't change them, because Write and Edit are refused there. Not every plugin qualifies: the session type (local or SSH) and `disableSideloadFlags` decide, and some plugins need a minimum Claude Desktop version. This read-only access is an exception to the roots set by `allowedWorkspaceFolders`.